**Q: Some answers in my long agent eval just end halfway through. Is the model giving up?**

It may not be. A model that runs out of output budget mid-answer gets marked wrong for a harness-configuration reason rather than a capability one, and that truncation is easy to misread as the model choosing to stop. For this reason, the audit checklist in Anthropic's eval-audit-and-sweep skill tells Claude to find the longest prompt and the longest plausible correct answer in the task set, then compare them against the configured context window and output-token cap. The checklist notes that clipping is especially common in agentic evals, where the trajectory grows over many turns.